**I'm writing an on-call runbook for Access Transparency log checks. What are the steps when all new events fail with a root hash mismatch at once?**

For the transparency log (in beta), that pattern means inclusion proofs are not reproducing the signed root hash, and an outdated `axt-verify` is the first thing to rule out.

1. Check whether you run the newest release.
2. If you don't, copy the state file, and keep that copy along with the output.
3. Run the newest release on the original `--state` file.

```bash
go install github.com/anthropics/axt-verify/cmd/axt-verify@latest
```

Treat it as a security finding if you were already on the newest release, or if the failures remain after upgrading. Keep the state file and output, and report it to your Anthropic account representative or Anthropic support.